**No cursor when fetching one MCP skill**

A request for exactly one Agent Skill yields one entry, so there is nothing to page through and the response omits a pagination cursor. That describes the `skills/get` result in the Model Context Protocol's Skills Extension, SEP-2640, created 2026-04-23 and Final. Caching metadata is a separate matter. Results of `resources/read` include the SEP-2549 attributes `ttlMs` and `cacheScope`, while SEP-2640 does not settle whether `skills/get` results should carry them too.